An answer can have every fact audited and still rest on a wrong premise. One Claude Cookbook run with Managed Agents showed this: an orchestrator team and a solo agent each confirmed twenty facts on nps.gov, but each recalled the park list from memory and ranked Kings Canyon tenth instead of Great Smoky Mountains. Nobody had asked for the decomposition of the question to be checked. The remedy is one extra delegation in which a worker confirms the premise, because the prompt's verification standard reaches no further than its wording.